At a travel agency, Lucía's deployed agent makes slow tool calls, and she wants it to keep answering messages while those calls are still running.

Version 0.2.0 of the Anthropic Terraform provider (2026-12-15) added `async_tools` to `anthropic_beta_deployment`. With it enabled, the agent can keep working and respond to messages while its tool calls run:

```hcl
async_tools = { enabled = {} }
```

A new deployment defaults to `{ disabled = {} }`, so she has to turn it on explicitly. Turning it off later also needs an explicit value. Removing the attribute keeps whatever value is current, so deleting the line would leave async tools on. To switch them off, she writes:

```hcl
async_tools = { disabled = {} }
```